One verb can decide how Claude should handle a bundled file in an Agent Skill on Claude Platform. An author who wants extracted fields writes "Run `analyze_form.py` to extract fields", which asks for execution. An author who wants Claude to look at complex logic writes "See `analyze_form.py` for the field extraction algorithm", which asks Claude to open the code rather than execute it. Leaving the intent unstated is the mistake to avoid. The second wording is known as reading the script as reference.